**Q: Which plugin features did Claude Code add to VS Code in January 2026? And can I pick up a remote session from the editor?**

Two releases brought plugin features to VS Code. Claude Code 2.1.10 (January 17, 2026) added an install count display to plugin listings and a trust warning shown when installing plugins. Then Claude Code 2.1.16 (January 22, 2026) added native plugin management support in VS Code.

Remote sessions came in 2.1.16 as well. That version let users browse and resume remote Claude sessions from the Sessions dialog in VS Code. One condition applied: the ability was added for OAuth users, so it depends on how you signed in.